Checking what a Claude Managed Agents beta session cost, reading its transcript, reviewing statistics for each tool, or looking through its threads does not require writing a script. All four are visible in the Console, in the session viewer. When you need to point a colleague at one particular event, use a deep link carrying `?event={event_id}` with that event's ID filled in.